**Tracing handoffs between cooperating agents**

Renée produces conferences with a lead agent that delegates venue research and catering to helpers. She wants a diagram of who spawned whom and which messages passed between them. Her engineer planned to have each agent narrate its handoffs in prose.

Managed Agents on Amazon Bedrock (beta Claude API) emits events for this activity on its session threads:

- `BetaManagedAgentsSessionThreadCreatedEvent` is emitted when a child thread is created. It is written to the parent thread's output stream so that clients observing the session see the creation.
- `BetaManagedAgentsAgentThreadMessageSentEvent` is an observability event on the sender's output stream when an agent-to-agent message is sent.
- `BetaManagedAgentsAgentThreadMessageReceivedEvent` is a delivery event written to the target thread's input stream when such a message arrives.

All three are among the events returned by `GET /anthropic/v1/sessions/{session_id}/events/stream`. The engineer can add a node for each created thread and an arrow for each message.